The routing guardrails in the "APIs vs MCP Routing" guide of the partner-built Zoom plugin for Claude are three rules for choosing between Zoom's REST APIs and Zoom MCP (Model Context Protocol):

- Do not route deterministic backend automation to MCP only.
- Do not route AI-agent tool discovery tasks to REST only.
- Prefer hybrid routing when both deterministic backend operations and AI-driven interactions are required.